**I was browsing the Claude marketplace and noticed the Sentry CLI plugin's description says "Skills", plural. So I'd be getting a whole bundle of them, right?**

No, the Sentry CLI plugin includes just one. Under "What's included", its Claude marketplace listing shows a single item, labeled as a skill and named `sentry-cli`. The plural does appear in the plugin's summary line, "Skills for using the Sentry CLI to interact with Sentry from the command line", but no second skill is listed. The `sentry-cli` skill is a guide, and its own description opens with the words "Guide for using the Sentry CLI to interact with Sentry from the command line." CLI here stands for command-line interface.